**Q: Our Zoom code from v2.x passes the SDK secret straight into `client.join()`. I figure that still works after moving to v3.x?**

It doesn't. According to the SDK Upgrade Guide in the partner-built Zoom plugin, from Anthropic's knowledge-work-plugins repository, the `sdkSecret` parameter was removed in v3.x. The call keeps `sdkKey` and `meetingNumber`, and it now takes a `signature` that is generated on the server side. The guide shows the two forms:

```javascript
// Old (v2.x)
client.join({
  sdkKey: key,
  sdkSecret: secret,  // REMOVED in v3.x
  meetingNumber: number
});

// New (v3.x) - signature generated server-side
client.join({
  sdkKey: key,
  signature: serverGeneratedSignature,  // NEW
  meetingNumber: number
});
```

The action that the guide recommends is to update the app to server-side signature generation for security.